**New to this. If I ask Claude to write a win-back email through Campaign Monitor, what do I actually end up with?**

You end up with a draft campaign saved in Campaign Monitor. Given a request such as "Draft a win-back email for inactive subscribers in our brand," the Campaign Monitor plugin for Claude builds the email using your brand colours and fonts, then sets the subject line and the preview text. It saves the result as a draft. Reviewing it and sending it are your steps, and you do both in Campaign Monitor. The connector itself can't send or schedule campaigns.